Anthropic's Claude Code changelog carried an entry titled "Chromium can now run inside Claude Code's sandbox on Linux." The entry concerns the Claude Code CLI. It announced a new setting, `sandbox.allowNestedUserNamespaces`, that lets sandboxed commands on Linux create user namespaces, which Chromium needs in order to run. The same entry warned that with the setting on, code from a sandboxed command can end up running outside the sandbox.